**Q: My whole group does fieldwork for months at a stretch and might not touch Claude. Once we're approved for the Claude Team plan for scientists, the discount is locked in for the full year regardless, isn't it?**

It isn't locked in if the group goes quiet. When a group on the Claude Team plan for scientists has no activity for 90 days, Anthropic may return it to standard Team pricing so that discounted seats go to active researchers. Anthropic emails the workspace admin before making that change. If your field season could run 90 days or longer without any activity, make sure your admin keeps an eye on that inbox.